**Q: I've always weighted WACC on market values. The valuation task in the initiating-coverage skill does the same, correct?**

A: Correct, with one exception for debt. Task 3 (Valuation Analysis) of the skill, in Anthropic's anthropics/financial-services repository, sets the capital structure weights for WACC (weighted average cost of capital) from market values, not book values. Equity (E) is share price × shares outstanding. Debt (D) is total debt, and book value is used if the bonds are not traded. Total value V is E + D, so the equity weight is E/V and the debt weight is D/V. In the skill's example, E is $5,000M (90.9%), D is $500M (9.1%) and V is $5,500M.